**Q:** I assume srt just writes an ordinary named temp file if it can't make the unnamed one for an oversized Linux profile?

**A:** It doesn't; Anthropic Sandbox Runtime (srt) has no fallback to a named file. An over-long profile needs a directory that accepts an `O_TMPFILE` file (`os.tmpdir()`, else `/dev/shm`) and a readable `/proc/self/fd`. If those are missing, srt refuses the profile at wrap time and gives the reason. When the unnamed file does work, timing matters: run the wrapped command string while the process that produced it is alive, and before `cleanupAfterCommand()` runs for that command, because that cleanup releases the profile. Profiles small enough to fit the command line use none of this machinery.